Seeing a chat in a list from Anthropic's Compliance API does not show that its attachments survive. Deleting a chat in claude.ai usually removes the attached files too, though exceptions exist, and the chat stays listed afterward. A request for one of those deleted files fails in the same way as a request for an ID that exists in no organization readable by the key: with a 404 `not_found_error` for the file.